Indian Railways tickets are booked on IRCTC, and a Claude user who wants to book, cancel or pay for one cannot do so through the connector that supplies live train, seat and fare answers in Claude. That connector is RailCore, an independent service with no affiliation to either IRCTC or Indian Railways.